**The `/plugin-name:skill-name` prompt**

`/plugin-name:skill-name` is the prompt format that invokes a plugin skill directly through the Claude Agent SDK. Replace the first part with the name of a loaded plugin and the second with the skill's name, then send the string as the prompt of `query()`. Sending `/my-plugin:greet` runs the `greet` skill from the plugin `my-plugin`. Direct invocation is one of two routes: Claude can also invoke the skills in a plugin's `skills/` directory autonomously when they are relevant.